**Q: `client.beta.skills.delete()` refuses to run while a Skill still has versions, right? I've been counting on that as a safety net in my TypeScript cleanup script.**

That safety net is gone as of version 0.122.0 (2026-08-27) of the Anthropic TypeScript SDK. Before that release, `client.beta.skills.delete()` refused the request while any version of the Skill existed. Version 0.122.0 changed it to delete the Skill together with all of its versions, so a script that relied on the refusal will now remove everything. Add your own check if you want to keep Skills that still have versions.

The return type changed in the same release. The method returns `BetaDeletedSkill`, which replaced `SkillDeleteResponse`, so update any imports or annotations that use the old name.